**I assumed lead triage in Anthropic's Small Business plugin would just tell me to push every prospect toward a demo. Is that how it goes?**

No. The happy-path example of the lead-triage skill picks a different next step for each sample lead, based on what that lead did. Sarah Chen replied with a question about API limits, so the advice is to open with her question and offer a 20-minute demo. Marcus Webb, a good fit who visited the pricing page twice but did not answer outreach, gets a softer touch: a case study instead of another demo ask. Priya Nair only opened the intro email and is approaching stale, so she gets one more value-add touch, an ROI one-pager, before being deprioritized.